**Setting a time limit on MCP tool calls (Claude Desktop on 3P)**

An administrator of a third-party (3P) Claude Desktop deployment can cap each MCP (Model Context Protocol) tool call at any whole number of seconds between 60 and 3,600. A configured cap reaches Code too, and its clock includes transfers, file approvals and forms. Choosing 180 is therefore stricter than the Claude tab's unset limit of 180 seconds, even though the numbers match. The integer key is `mcpToolTimeoutSec`, labeled MCP tool call timeout and supported from version 1.37937.0.

```json
{"mcpToolTimeoutSec": 3600}
```